**Endpoint for an organization's current Security posture results?**

It's in the Compliance API:

```
GET /v1/compliance/organizations/{organization_id}/security_posture
```

Replace `{organization_id}` with the ID of the organization you want. Anthropic added the endpoint on November 5, 2026, when the Compliance API gained Security posture data in beta for Claude Enterprise organizations. It returned an organization's current Security posture results.

For changes over time, the same release used a different part of the Compliance API. The Activity Feed recorded changes to attestations on the **Security posture** page, which is found in claude.ai **Organization settings**. That recording was part of the same Claude Enterprise beta.